`__ssid`, `anthropic-device-id`, `anthropic-consent-preferences` and `cai_touch` are Anthropic's first-party security cookies, all in the necessary category that cannot be refused. `__ssid` lasts 13 months on anthropic.com and claude.ai. `anthropic-device-id` lasts 10 months on claude.ai and console.anthropic.com. `anthropic-consent-preferences` lasts 1 year on anthropic.com and claude.ai, and `cai_touch` lasts 1 year on claude.ai.